**Q: I set Claude Code to `haiku` and figured everything would run on Haiku. Why did plan mode use Sonnet?**

That's expected: with the `haiku` alias, Claude Code uses Sonnet in plan mode.

An `availableModels` allowlist, the setting that limits which models are permitted, can change which model plans. On the Anthropic API and Claude Platform on AWS, if the list blocks the Sonnet version that plan mode would use, Claude Code moves to the newest Sonnet version that is allowed. That substitution requires the `haiku` alias itself to be allowed. If no Sonnet version qualifies, plan mode runs on Haiku.